"The Complete Guide to Building Skills for Claude," published by Anthropic, tells readers that by the end they will be able to build a functional skill in a single sitting. A skill is a set of instructions, packaged as a simple folder, that teaches Claude a task or workflow. The guide estimates about 15-30 minutes to build and test a first working skill using the skill-creator.